**Q: I assumed the cease-and-desist outline in claude-for-legal's /demand-draft just tells the other side to stop. Is that all it asks for?**

No, it asks for more. The cease-and-desist skeleton in Anthropic's litigation-legal plugin, used when you have supplied no template of your own, demands four things: cease immediately, remove, account for past use, and confirm compliance in writing. Before that demand, the letter names the parties, identifies the right asserted (trademark, copyright, contract or common law), and sets out the specific infringing acts with dates and evidence. After it come a compliance deadline and the consequences of non-compliance: litigation, injunctive relief, statutory damages if applicable, and fees. A preservation demand covers documents, metadata and systems related to the alleged conduct, and the signature block closes the letter.